An operations engineer at a logistics company reviews every dependency before it enters the team's Rust codebase. A developer has asked to add a library for calling Claude, and she wants to know how stable it is and whether a routine update could stop existing code from compiling or behaving as before.

The library is the Rust SDK for the Claude API, installed from crates.io with `cargo add anthropic`. Anthropic announced it on December 16, 2026, as a public beta. Before version 1.0, its minor releases may include breaking changes, meaning changes that can require the calling code to be adjusted. For her review, the answer is that a minor version update of this SDK is not guaranteed to be compatible with code written for the previous one until version 1.0 arrives.